A skipped file, tests that were never run, or a refactor abandoned halfway point to one fix in Claude Code: raising the effort level, which controls how much work Claude puts into a request. A wrong answer despite full pertinent context and a clear attempt points to another fix, switching to a more capable model. Lydia Hallie set out this diagnosis in her claude.com article of July 7, 2026, on choosing a Claude model and effort level in Claude Code.